A release notes generator needs both the project's files and GitHub's tool server. Its developer stored one GitHub credential, then got confused about whether that single entry also covers getting the code into the agent's workspace.

Claude Managed Agents (beta) keeps the two in different places. The `github_repository` resource, which mounts the code into the session, carries its own `authorization_token`. The credential for the GitHub MCP server (the external server that provides GitHub tools) lives in a vault, a credential container attached through `vault_ids`. One Ruby SDK call supplies both:

```ruby
session = client.beta.sessions.create(
  agent: agent.id,
  environment_id: environment.id,
  async_tools: {type: "enabled"},
  vault_ids: [vault.id],
  resources: [
    {
      type: "github_repository",
      url: "https://github.com/org/repo",
      mount_path: "/workspace/repo",
      authorization_token: "ghp_your_github_token"
    }
  ]
)
```

She therefore passes the vault for the tools and also sets the token on the repository entry.